**Claude's `PATH` and Bazel in Claude Code 2.1.347**

Claude's `PATH` changed in Claude Code 2.1.347 for the sake of the new `rm` check, which refuses to `rm` your home folder, the whole disk or a top-level system folder. One possible side effect involves Bazel 8 or earlier, which may rebuild as you and Claude take turns. If that happens, set both of these flags in Bazel's config, with your own `PATH` filled in:

```
--action_env=PATH=<your PATH>
--host_action_env=PATH=<your PATH>
```